**A blank course name in the chart**

Wei's chart of sign-ups per course, built for a hotel group's training team, groups records by course name and has grown a bar with no label. The records come from the Claude API's List Academy Enrollments endpoint, `GET /v1/organizations/academy/enrollments`, where each enrollment covers one member and one Claude Academy course.

Two fields describe the course. The `course_id` is its ID, with the `acco_` prefix, such as `acco_tk9do23ky8ac`. The `course_title` is the course's current title in English, such as "Claude Code 101", and it is null when the course is no longer offered to the organization. That null produces the blank bar. Wei should group by `course_id`, which is always a string, and display the ID when the title is null.

The endpoint accepts an Admin API key with the `read:academy` scope. It serves Claude Enterprise organizations only, not Claude Platform (Claude Console) organizations or those with HIPAA readiness enabled.